What happens to the transcript of an agent's run? In Claude Managed Agents (beta), it persists, and it stays until the developer deletes it, since sessions (running agent instances) are stateful resources. On the question of eligibility, Managed Agents is marked as not eligible for zero data retention, abbreviated ZDR. Only self-hosted Managed Agents under Legacy ZDR fall outside that rule.